**Onboarding memo: operating custom Skills on a cloud platform**

New operators of custom Agent Skills, the uploaded folders of instructions, scripts and resources that extend Claude, should know what a delete does, where it is logged and which retention terms apply.

**A delete takes everything.** In the Claude Skills API without the `skills-2025-10-02` beta header, this request removes the Skill and all of its versions at once:

```
DELETE /v1/skills/{skill_id}
```

Operators who worked with the beta may remember that it refused to delete a Skill while versions existed. That protection is absent after migration, so tooling that depended on it must supply its own check.

**Logs must be turned on.** For Claude Platform on AWS, Skills API requests are audited through AWS CloudTrail data events. For Claude Models on Google Cloud (Anthropic managed), the equivalent is Data Access logs in Cloud Audit Logs.

**Console actions on Google Cloud need a second log.** Data Access logs can miss what someone does in the Claude Console. To capture those actions, turn on the organization's Compliance API and use its Activity Feed, which records the creation and deletion of Skills and Skill versions. A Skill deleted in the Console while the Compliance API was off leaves no entry in that feed, and the entry cannot be recovered afterward.

**Standard retention applies.** Agent Skills fall outside Zero Data Retention (ZDR) arrangements. A Skill's definition and the data from executing it are retained under Anthropic's standard data retention policy.